A front-end developer named Tomasz has heard colleagues talk about getting design feedback and handoff specs from Claude, and he wants the same setup on his own machine. He needs to know what to type.

Anthropic's Design plugin, hosted in the anthropics/knowledge-work-plugins GitHub repository, is installed with two commands run in order:

```bash
claude plugin marketplace add anthropics/knowledge-work-plugins
claude plugin install design@knowledge-work-plugins
```

The first line adds the repository as a plugin marketplace. The second installs the plugin called `design` from that marketplace, which is why its name is written as `design@knowledge-work-plugins`. Tomasz then has a plugin that helps with design critique, design system management, UX writing, accessibility, research synthesis and developer handoff.